**Q: For a Zoom Contact Center chat integration, I keep one global "current conversation" object in memory. That should be enough, shouldn't it?**

Not under the guidance in the partner-built Zoom plugin for Claude (Anthropic's knowledge-work-plugins repository). Its context-switching contract, the rules for handling a change in the active engagement, says never to assume a single engagement in memory for messaging channels.

The contract has you treat `engagementId` as the primary state key, so each engagement's state is stored under its own identifier. It also says to restore state on each engagement context change. When the context moves from one engagement to another, look up the state saved under the new `engagementId` and restore it, including any draft data scoped to that engagement.